Two components share each pod of a Claude Enterprise MCP tunnel stack installed on Kubernetes with Helm. One is the tunnel client, built from the `tunnel-client` image, and the other is the proxy, built from the `tunnel-gateway` image. The chart has no separate label for the pod as a whole. It applies one name to the pods and to the proxy alike, and that name is `gateway`.